**First time with workflows in Claude Managed Agents. When one of the workflow's agents calls my tool, where does that show up, and when do I reply?**

It shows up on the session's primary event stream. In Claude Managed Agents (beta), a workflow run's agents work in their own threads, and a tool call or confirmation request from one of them carries `session_thread_id` naming that thread. Reply as soon as the event arrives, passing its `id` as `tool_use_id` (confirmations) or `custom_tool_use_id` (custom tool results). Waiting for `session.status_idle` is a mistake, because the session can stay `running` while other threads work.

```python
# Python SDK, on an allowed agent.custom_tool_use event
client.beta.sessions.events.send(
    session_id,
    events=[{"type": "user.custom_tool_result",
             "custom_tool_use_id": event.id,
             "content": [{"type": "text", "text": result}]}],
)
```